Match recaps for a football news app come from Claude Models on Google Cloud (Anthropic managed), under an organization with a Legacy Zero Data Retention (ZDR) arrangement. The developer has a tested Cloud Storage bucket and intends to pick it in the settings of the long-running production workspace.

For this platform and this arrangement, customer-owned storage in Enterprise Frontier Safeguards (EFS, in beta) calls for two changes to that plan. First, talk to the Anthropic account team before selecting or attaching the bucket, because Sealed Safety Data, the data that this storage is meant to hold, might go to Anthropic-managed storage at first. Second, in the Claude Console, use a new workspace instead of the existing one. While creating it, select the **Enterprise Frontier Safeguards** card and the bucket.